**Managed hooks** and **Member-added hooks** are two Claude Code settings on the Claude for Government **Config** page, visible during early access once the agency has access. **Managed hooks** (default None) run in every member's Claude Code sessions; an example is a command that writes an audit record after a tool use. **Member-added hooks** (default **Blocked**) decides whether hooks and custom status lines that members set up in their own or their projects' settings run as well. Managed hooks still run, and in Claude Desktop so do hooks inside plugins.